**House rules for displaying Claude output (Claude Messages API, Anthropic Python SDK)**

These conventions apply to any code that puts text from the Claude Messages API in front of a reader.

**Rule 1: Read `stop_reason` before using `content`.** The field explains why generation ended. Values such as `max_tokens`, `pause_turn`, `tool_use` and `refusal` call for different handling, so the check is routine, not something added after a bug report.

**Rule 2: Detect truncation on the returned response.** A cut-off answer comes from a request that succeeded. Test `response.stop_reason == "max_tokens"` once `client.messages.create(...)` has returned, and reserve `except anthropic.APIStatusError` for requests that failed.

**Rule 3: Tell the reader when output is incomplete, and name the cause.** Two values mean truncation here: `max_tokens` (our output limit) and `model_context_window_exceeded` (the model's context window filled up). Claude 4.5 and later models can return the second value; earlier models need the `model-context-window-exceeded-2025-08-26` beta header.

```python
NOTES = {
    "max_tokens": "[Response truncated due to max_tokens limit]",
    "model_context_window_exceeded": "[Response truncated due to context window limit]",
}

def render(response):
    text = next((block.text for block in response.content if block.type == "text"), "")
    note = NOTES.get(response.stop_reason)
    if note:
        return f"{text}\n\n{note}"
    return text
```

The `render` function deals only with truncation. Responses that stop for tool use, a pause or a refusal are routed elsewhere under Rule 1.

**Rule 4: Choose between labelling and continuing for each feature.** A notice suits a quick preview where a partial answer is acceptable. For a document that users need in full, the application can instead continue generating from where the response left off. Requests that enable Resumable Messages (beta) follow that feature's own steps for these two stop reasons.